**A waiting loop that never sees progress**

At a board game review site, a Java job submits hundreds of rulebook summaries to Claude and then checks the same object over and over. The status never changes, because the code keeps reading the copy that it received at submission.

With the Message Batches API, which processes requests asynchronously, the Java SDK's polling pattern has three parts: test the status, sleep, and fetch a fresh `MessageBatch` with `retrieve`.

```java
while (!batch.processingStatus().equals(MessageBatch.ProcessingStatus.ENDED)) {
    Thread.sleep(60_000);
    batch = client.messages().batches().retrieve(batch.id());
}
System.out.println("Succeeded: " + batch.requestCounts().succeeded());
```

The status is a class rather than an enum, hence `equals`. The one-minute sleep is an example interval. After the loop, `batch.requestCounts().succeeded()` gives the number of requests that succeeded. Most batches end within 1 hour, though the loop may run up to 24 hours.